Daniel is a purchasing manager whose name appears on his employer's website. A friend in sales mentions using a lead-finding tool in Claude, and Daniel wonders whether he is in it and whom he would ask.

The tool is Enrichley, a plugin on the Claude marketplace for B2B (business-to-business) leads. People can ask whether Enrichley holds their data, request deletion or opt out by visiting https://enrichley.com/data-removal or emailing privacy@enrichley.com.

Enrichley also states its legal basis. Where it acts as controller, the party that decides how data is processed, its processing relies on legitimate interests under GDPR Art. 6(1)(f), part of the European Union's data protection regulation. It says sale or sharing opt-outs under CCPA/CPRA, California's privacy laws, are available. Details are at https://enrichley.com/privacy-policy.